Sending "Hello!" to `us.anthropic.claude-opus-4-6-v1` on Amazon Bedrock from Anthropic's Rust SDK looks like this when a bearer token replaces AWS credentials:

```rust
let client = bedrock::ClientBuilder::from_env()
    .auth(bedrock::Auth::ApiKey("your-bearer-token".into()))
    .region("us-west-2")
    // Required for models numbered 4.6 or lower
    .default_header("anthropic-version", "bedrock-2023-05-31")
    .build()?;

let params = MessageCreateParams::builder()
    .model("us.anthropic.claude-opus-4-6-v1")
    .max_tokens(1024)
    .messages([MessageParam::user("Hello!")])
    .build();
let message = client.messages().create(params).await?;
```

The header line is there because the model is numbered 4.6. The token itself travels in `bedrock::Auth::ApiKey`, handed to `.auth(...)`.